**Q: Our company pays for Claude through AWS. What exactly is "Claude Platform on AWS", and can our desktop app use it?**

Claude Platform on AWS is the Claude API itself. Anthropic operates the service, and the charges are billed through your AWS account. Claude Desktop on 3P, the version of the desktop app that you configure with an inference provider, can use it as that provider. The condition is that your organization has a Claude Platform on AWS workspace. If it does, you point Claude Desktop on 3P at that workspace and authenticate with AWS sign-in, an AWS profile, an API key, or a helper script. Keep the two roles separate in your mind: AWS handles the billing, while Anthropic runs the API.